`ToolSearchToolRegex20251119` defines tool search in the Claude C# SDK. Its `Type` property must be set explicitly when the object is constructed, and the object is wrapped in a `ToolUnion`:

```csharp
new ToolUnion(new ToolSearchToolRegex20251119
{
    Type = ToolSearchToolRegex20251119Type.ToolSearchToolRegex20251119
})
```

Tool search is a non-beta feature, so requests containing this tool are sent with `client.Messages.*`.